**Q: Planning a Friday night cutover: all our high-volume Claude Opus 5.5 traffic flips to Claude Opus 5.6 at once. Any capacity gotchas on the Claude API?**

Yes, one: spread the move out instead of flipping everything together. Claude Opus 5.6 has its own ramp limit, separate from Claude Opus 5.5's, so heavy traffic should shift over gradually.

Rate limits work differently from the ramp limit. On the Claude API, Claude Opus 5.6 shares them with Claude Opus 5.5, and that sharing includes any custom limits you have. While you run both models during a staged cutover, plan against that one shared set of rate limits rather than expecting a second allowance for the new model.